**Confirming that self-hosted sessions really call your cloud account**

To verify that model requests from a Claude Code self-hosted environment land in your own AWS or Google Cloud account, find them in the account's metrics or request logs. Self-hosted environments, in public beta for Team and Enterprise plans, run cloud sessions on your infrastructure through a runner process that can be configured for Amazon Bedrock or Google Cloud's Agent Platform. An environment check from within a session can't stand in for the logs, because it shows what was configured and not which requests were sent. That check is:

```bash
env | grep -E 'CLAUDE_CODE_USE_(BEDROCK|VERTEX)'
```